If a member uploads a file on claude.ai, who decides whether it is kept? For some uploads, a Claude Enterprise organization could hand that decision to its own AI security server from December 4, 2026. The server either allowed the file or denied it, and it did so ahead of storage. This capability belongs to Inference hooks and is named File checks. It was released as a beta and does not reach all uploaded files.